`client.messages.stream` is the Anthropic Python SDK call that the Claude Cookbook speculative prompt caching example (May 15, 2025) uses to measure time-to-first-token (TTFT). With an `AsyncAnthropic` client it opens the stream through `async with`, iterates over `stream.text_stream`, and records the elapsed time at the first chunk that is not blank. `full_message` holds the context and question, `MODEL` is `claude-sonnet-5-5`, and `DEFAULT_CLIENT_ARGS` supplies `system` and `max_tokens`.

```python
start_time = time.time()
first_token_time = None
async with client.messages.stream(
    messages=[full_message],
    model=MODEL,
    **DEFAULT_CLIENT_ARGS,
) as stream:
    async for text in stream.text_stream:
        if first_token_time is None and text.strip():
            first_token_time = time.time() - start_time
            break
```